`com.anthropic:anthropic-java`, the dependency used to install the Anthropic Java SDK, contains no logic of its own. It depends on two other artifacts and exposes their APIs. The first, `anthropic-java-core`, carries the core SDK logic and does not depend on OkHttp. The second, `anthropic-java-client-okhttp`, is the one with the OkHttp dependency. Because the SDK is divided into these three artifacts, a project can replace the default HTTP client without pulling in dependencies that it doesn't need.